**Gains that appear only on the cases being read**

A developer moves the worst baseline cases of a Claude app's eval into the group used for analysis, iterates for several rounds, and sees that group's score climb nicely. The held-out cases score the same as before. Low scorers tend to return toward the mean when run again, and fixes aimed at pathological cases serve the tail. A healthy train gain beside a flat test set is the signature of a train slice picked by low baseline score.